An embroidery shop converts customer logos into stitch patterns with a desktop design program that offers no programming interface, only menus and dialogs. Its developer wants Claude to work through those menus and assumes the program must first be uploaded somewhere for Anthropic to run.

The fit on Claude Platform is the computer use tool, which gives Claude screenshots plus mouse and keyboard control for autonomous desktop interaction. Nothing is uploaded for Anthropic to operate. The tool is an Anthropic-defined client toolset: Anthropic defines the tools, Claude asks for actions, and the developer's application executes each one in an environment that the developer controls.

The developer declares `{"type": "computer_toolset_20260801"}` in `tools` of a Messages API request, with a model such as `claude-opus-5-6`. The application runs each `tool_use` block in order against the design program, returns one `tool_result` block for each, and calls the API again.